A code review bot runs on Claude Managed Agents through Claude Platform on AWS. A weekly tidy-up job should put finished sessions away, and the team does not want that job to be able to delete them.

AWS IAM can enforce the split, because archiving and deleting are separate `aws-external-anthropic` actions:

| Route | IAM action |
| --- | --- |
| `POST /v1/sessions` | `CreateSession` |
| `GET /v1/sessions` | `ListSessions` |
| `GET /v1/sessions/{id}` | `GetSession` |
| `POST /v1/sessions/{id}` | `UpdateSession` |
| `POST /v1/sessions/{id}/archive` | `ArchiveSession` |
| `DELETE /v1/sessions/{id}` | `DeleteSession` |

The tidy-up role receives `ListSessions`, `GetSession` and `ArchiveSession`, and `DeleteSession` stays out of its policy. The bot needs `CreateSession` to start sessions. All six session actions are CloudTrail Data events, the class for high-volume, data-plane operations.